The Anthropic Go SDK installs with `go get github.com/anthropics/anthropic-sdk-go/v2`. `anthropic.NewClient()` creates a client, and `client.Messages.New` sends a Messages API request described by `anthropic.MessageNewParams`. The method takes a context and returns a message and an error, with the reply in `message.Content`. This program calls Claude Opus 5.6:

```go
package main

import (
	"context"
	"fmt"
	"log"

	"github.com/anthropics/anthropic-sdk-go/v2"
)

func main() {
	client := anthropic.NewClient()
	hello := anthropic.NewTextBlock("Hello, Claude")
	params := anthropic.MessageNewParams{
		Model:     anthropic.ModelClaudeOpus5_6,
		MaxTokens: 1024,
		Messages:  []anthropic.MessageParam{anthropic.NewUserMessage(hello)},
	}
	message, err := client.Messages.New(context.TODO(), params)
	if err != nil {
		log.Fatal(err)
	}
	fmt.Println(message.Content)
}
```